Leaving UserProfileId blank widens what an Enterprise Frontier Safeguards (EFS) S3 bucket's roles accept. With no value, they require the external ID `anthropic-efs:${OrganizationId}` and take Anthropic's calls for the entire organization, which may cover other customers of the company that offers Claude. Supplying one customer's user profile ID (it starts with `uprof_`) changes the required value to `anthropic-efs:${OrganizationId}:${UserProfileId}`, so only calls made for that customer get through. A bucket meant for a single customer should not be deployed without it. Anthropic's CloudFormation template makes the choice with a condition called `HasUserProfileId`.